**Which MCP Apps SDK version goes with MCP SDK 1.x**

A JavaScript server built on the `1.x` MCP SDK, `@modelcontextprotocol/sdk`, needs the matching release line when it adds an MCP App (interactive UI shown inside a Claude conversation). The match is the `1.x` line of the MCP Apps SDK, selected with the `^1` range and then checked by listing top-level packages:

```bash
npm install @modelcontextprotocol/ext-apps@^1
npm ls --depth=0
```

For a known-good reference point, the exact release used to verify the MCP Apps quickstart in Claude's docs was `@modelcontextprotocol/ext-apps@1.7.5`.